A hobbyist runs one Rivet module for a book club's Zoom setup on a home server. Another program on that machine already listens on 8080, and she wants her Zoom integration to receive requests somewhere else.

The standardized key for this is `RIVET_PORT`. The Rivet SDK reference in the partner-built Zoom plugin for Claude defines it as the HTTP receiver port for a single-module setup. It is optional, and the reference says the default is often 8080. "Often" means the default is not guaranteed to be 8080 in every case, but it is a likely source of her clash.

She adds the key to `.env` with a port that is free on her server, for example:

```env
RIVET_PORT=4001
```

If she later runs several modules, the reference provides separate per-module keys for that case, such as `RIVET_CHATBOT_PORT` and `RIVET_TEAMCHAT_PORT`.